Transcript persistence in Claude Code could once be switched off without any notice by a zero in one settings.json field. On April 1, 2026, version 2.1.89 replaced that silent behavior with a validation error that rejects the value. The field and value in question are `cleanupPeriodDays: 0`.